**Project code loads before a migration is approved**

Holding a migration in Claude Code doesn't mean nothing from the project executes. To show which migrations are pending, the Blast Radius mod calls the status command of whichever tool the project uses, such as `python3 manage.py showmigrations`. The project's code is loaded at that point, ahead of any Proceed or Cancel decision. Should the status call fail, Blast Radius reports in its pane that the pending migrations could not be listed.